**Briefing: the pdf-viewer plugin in the Claude marketplace**

The Claude plugin marketplace on claude.com includes a plugin named pdf-viewer, which is for working with PDF files. Its page is at https://claude.com/marketplace/plugins/pdf-viewer-5f8ba9 and carries an "Add to Claude" link.

The listing describes the plugin in one line: "Read, annotate, and interact with PDF files — interactive viewer with search, navigation, annotations, form filling, and text extraction". That line names three activities, which are reading, annotating and interacting with PDFs. It also names five features of the interactive viewer, which are search, navigation, annotations, form filling and text extraction.

Under the heading "Tools", the pdf-viewer page gives nine entries by name, in this order:

1. `list_pdfs`
2. `display_pdf`
3. `interact`
4. `read_pdf_bytes`
5. `save_pdf`
6. `poll_pdf_commands`
7. `submit_page_data`
8. `submit_save_data`
9. `submit_viewer_state`

The names fall into three groups by spelling. Five of them contain "pdf": `list_pdfs`, `display_pdf`, `read_pdf_bytes`, `save_pdf` and `poll_pdf_commands`. Three begin with the prefix `submit_`, namely `submit_page_data`, `submit_save_data` and `submit_viewer_state`. The remaining tool, `interact`, is the only one whose name is a single word, and it repeats one of the three verbs in the plugin's description. The word "save" occurs in two different tool names, `save_pdf` and `submit_save_data`, which are separate entries.